Once the old server chart has deployed successfully, a Kubernetes rollback of self-hosted Claude Managed Agents still has to return each environment to the old release. Three values differ per environment: the Helm release name, the namespace and the sandbox values file. In the example they are `cma`, `cma` and `cma-values.yaml`:

```bash
helm upgrade cma kubernetes/chart --namespace cma -f cma-values.yaml --wait
```

What this command deploys is the old release's sandbox chart, found at `kubernetes/chart`.